**Platform coverage for Claude citations**

*Document citations: first-party Claude API only, or cloud providers too?*

Cloud providers too. Citations let Claude attach the exact supporting passages from your documents to its claims, and the feature is available through the Messages API, for all models, on seven platforms:

- Claude API
- Amazon Bedrock
- Amazon Bedrock (bedrock-runtime)
- Claude Platform on AWS
- Claude Models on Google Cloud (Anthropic managed)
- Claude Models on Google Cloud (Google managed)
- Microsoft Foundry

The feature's status is stable on each of them. The condition to keep in mind is the API: support comes through the Messages API, and Managed Agents does not offer citations.